A site reliability engineer, Oren fires dozens of short spoken instructions at the Claude Code CLI, and the small pause between pressing `Space` and the start of recording irritates him. That pause is the warmup of voice dictation's hold mode: Claude Code recognizes a held key from rapid key-repeat events, and the footer shows `keep holding…` until recording begins.

There are two ways to skip it. The first is tap mode, which has no warmup: one tap with an empty prompt starts recording, and a second tap sends a transcript of three or more words.

```
/voice tap
```

The second is to rebind the dictation key, the `voice:pushToTalk` binding, to a modifier combination like `meta+k`. Modifier combinations start recording on the first keypress, so Oren can keep hold mode without the wait.